**Q: After an upgrade, our Claude Code self-hosted runner prints a `[runner:warn]` line about certificates being left out. What is it telling us?**

It reports the result of certificate filtering. The self-hosted runner builds a certificate file for Anthropic-managed git, and Claude Code 2.1.307 (October 21, 2026) changed that file so that its trusted certificates are filtered the same way the Claude Code command-line interface (CLI) filters them. When certificates are left out of the file, a `[runner:warn]` line gives their number. So the figure on that line is a count of certificates that did not make it into the file built for Anthropic-managed git.